Wen has finished the on-off settings for a tightly closed Claude Desktop deployment at a shipyard design office. What remains are the entries that take lists and addresses: which built-in tools to remove, which hosts and folders to allow, and which collector to use.

The Locked down security profile for Claude Desktop on third-party (3P), the example configuration for air-gapped or maximally restricted environments, gives four such values:

- `disabledBuiltinTools`: `["WebSearch","WebFetch"]`
- `allowedEgressHosts`: `[]`
- `allowedWorkspaceFolders`: `[{"path":"~/Documents/Claude"},{"path":"~/Claude/Projects"}]`
- `otlpEndpoint`: `<your-collector>`

The host list is empty, and the folder list includes `~/Claude/Projects`, where Claude Desktop keeps project files by default. Wen substitutes the office's own OTLP collector for the placeholder. If the deployment is on a Claude apps gateway, or predates Claude Desktop 19.28495.0, she writes the empty list under the earlier name `coworkEgressAllowedHosts`.